Vapi MCP, a connector in the Claude marketplace, lets Claude give tools to voice agents built on Vapi. These are the tools that an agent uses during a phone call, with booking, lookups and call transfers as examples. Claude can create such tools and edit them. The connector's own tools for this work, which Claude uses in the user's Vapi account, include `create_tool` and `get_tool`.